**`SDKRateLimitInfo` and `SDKRateLimitEvent`**

`SDKRateLimitInfo` and `SDKRateLimitEvent` are types that Claude Code 2.1.45 added to the SDK. They enable SDK consumers to receive rate limit status updates, including utilization, reset times and overage information. Version 2.1.45 also added support for reading `enabledPlugins` and `extraKnownMarketplaces` from directories passed with `--add-dir`.